**Unreadable values and placement of the SSH sandbox setting**

An unreadable value for the SSH sandbox-failure setting in Claude Desktop on 3P is treated as `refuse`, so new SSH sessions stop on hosts where the sandbox cannot start. Within an administrator's configuration the setting is in force unless two things are true together: `allowedWorkspaceFolders` is unset and `allowedEgressHosts` contains `*`. Its correct location is the Admin Console or bootstrap server whenever one of those supplies the configuration, not the MDM profile. The key with these rules is `sshHostSandboxUnavailable`.